**Session `interpreters` and `polls` in the Zoom Events API**

The `interpreters` and `polls` paths of a session follow the same pattern in the Zoom Events API: GET lists the items, and PUT creates or updates them. Both pairs fall under the Sessions tag in the Events reference of the partner-built Zoom plugin for Claude, and each path requires an event ID and a session ID.

```
GET /zoom_events/events/{eventId}/sessions/{sessionId}/interpreters  getSessionInterpreterList
PUT /zoom_events/events/{eventId}/sessions/{sessionId}/interpreters  updateSessionInterpreters
GET /zoom_events/events/{eventId}/sessions/{sessionId}/polls         getSessionPolls
PUT /zoom_events/events/{eventId}/sessions/{sessionId}/polls         updateSessionPolls
```